**Q: I've built retry layers before. Am I reading the Zoom plugin's meeting creation sample right that a 400 or 401 from Zoom isn't retried?**

Yes. The `createMeetingCommand` example in the partner-built Zoom plugin (anthropics/knowledge-work-plugins) retries only on status codes 429, 500, 502, 503 and 504, with the options `{ retries: 4, baseMs: 300, maxMs: 5000 }`. On success it records success on the circuit breaker that guards the Zoom API, caches the result under the idempotency key for 3600 seconds, and publishes `meeting.created`. On failure it records a breaker failure and rethrows the error. Here `op` is the function that calls Zoom:

```ts
try {
  const created = await retry(
    op,
    { retries: 4, baseMs: 300, maxMs: 5000 },
    (e) => [429, 500, 502, 503, 504].includes((e as any).status),
  );

  deps.breaker.recordSuccess();
  await deps.idempotency.put(input.idempotencyKey, created, 3600);
  await deps.queue.publish('meeting.created', { meetingId: created.id, hostUserId: input.hostUserId });
  return created;
} catch (e) {
  deps.breaker.recordFailure();
  throw e;
}
```